**My TypeScript Agent SDK app used our LLM gateway fine until I added `options.env` with one extra variable. I thought it got merged with what I'd exported?**

Not in the TypeScript Agent SDK. By default the spawned Claude Code process inherits the parent environment, but once you set `options.env`, it replaces that environment entirely, and your exported gateway variables are dropped. Spread `process.env` into the object to retain them:

```ts
const result = query({
  prompt: "...",
  options: {
    env: {
      ...process.env,
      ANTHROPIC_BASE_URL: "https://llm-gateway.example.com",
      ANTHROPIC_AUTH_TOKEN: process.env.GATEWAY_KEY,
    },
  },
})
```

Here the base URL and token are also set explicitly, with the token read from `GATEWAY_KEY`. The merging you expected is how the Python Agent SDK's `env` option behaves.